Because her screenplay-feedback site handles very long scripts, a developer picked the most expensive model she could find, believing that a higher price bought more room. The bill is now the problem.

Room is the same across these five models. Claude Fable 5.2, Claude Mythos 5.2, Claude Opus 5.6, Claude Sonnet 5.6 and Claude Haiku 5.5 each have a 1M-token context window and 128K max output. Base prices per million tokens, input then output, differ widely:

- Claude Fable 5.2 and Claude Mythos 5.2 (the latter for verified organizations only): $8 / $40
- Claude Opus 5.6: $4 / $20
- Claude Sonnet 5.6: $2 / $10
- Claude Haiku 5.5: from $0.10 / $0.50

Moving from Claude Fable 5.2 to Claude Opus 5.6 halves the per-token rates, and Claude Sonnet 5.6 cuts them to a quarter, with no loss of context size.